**Submitting Form 20A to CDT**

Form 20A, the Statewide Telecommunications/IT Order Request used to buy Claude through California's Statewide IT Shared Services (SITeS) program, is submitted to the California Department of Technology (CDT) once it is complete. The method depends on the type of buyer. State entities submit through the OSTP Intake portal. Local agencies email the completed form to CDTStatewides@state.ca.gov.